**New to the Ruby SDK. Where do I set my tool's name, and where do things like `strict` or `defer_loading` go?**

In the Anthropic Ruby SDK, a tool is a subclass of `Anthropic::BaseTool`, and its `name` is derived from the class name. `doc` declares the `description`, and `input_schema` declares the `input_schema`.

Every other property of the tool definition goes through `tool_options`, including `strict`, `cache_control`, `defer_loading`, `allowed_callers`, `eager_input_streaming` and `input_examples`. In this example `CalculatorInput` is your input schema class:

```ruby
class Calculator < Anthropic::BaseTool
  doc "i am a calculator and i am good at math"
  input_schema CalculatorInput
  tool_options strict: true

  def call(expr)
    expr.lhs.public_send(expr.operator, expr.rhs)
  end
end
```